**Q: My tutoring app has sessions of 50 turns or more on Claude Sonnet 4. What changes for long conversations on Claude Sonnet 5.6?**

You gain room, and you may pay more. Claude Sonnet 5.6 has a larger context window and a larger output limit than Claude Sonnet 4, and the same is true relative to Claude Sonnet 4.5 and Claude Haiku 4.5.

The cost side comes from thinking. On Claude Sonnet 5.6, the thinking from earlier turns stays in context and is billed as input. By turn 50, a session carries the reasoning from its previous turns along with the visible messages, so long conversations can cost more. Include that retained thinking when you estimate the price of a full session.